**I assumed the customer details stored on a user profile had been checked by Anthropic before they show up in responses. Is that right?**

No. In the Claude API's beta User Profiles API, a user profile is a registration of one end customer that your platform serves, and the `BetaUserProfileExternalUserDetails` object holds details about the entity the profile represents exactly as the platform states them. Anthropic does not verify them, so they are the platform's own statement. The object's shape is predictable: every field is present, and each one reads `null` until the platform supplies a value. An unset detail therefore shows up as a `null` value, not as a missing key.